**Where does the model name go when I define a Managed Agents agent with the Go SDK?**

It goes in the `ID` field of a small config struct. The `Model` field of `anthropic.BetaAgentNewParams` takes an `anthropic.BetaManagedAgentsModelConfigParams` value rather than a bare model string, so an agent on `claude-opus-5-6` looks like this:

```go
agent, err := client.Beta.Agents.New(ctx, anthropic.BetaAgentNewParams{
    Name: "Release Notes Writer",
    Model: anthropic.BetaManagedAgentsModelConfigParams{
        ID: "claude-opus-5-6",
    },
    System: anthropic.String("You write concise release notes."),
})
if err != nil {
    panic(err)
}
```

The struct is passed by value, without `&`, and the `ID` inside it is a plain string that needs no `anthropic.String` wrapper. `System`, right beside it, does use that wrapper.